**Q: New case in the legal-clinic plugin. What goes in the communications log first?**

The intake contact. In the legal-clinic plugin of Anthropic's claude-for-legal GitHub repository, the `/client-comms-log` skill keeps one communications log per case, and its integration with `/client-intake` says that the first entry in every new case's log is the intake contact. First here means earliest in time. The skill prepends new entries so that the most recent is at the top, which means the intake entry moves down the file as later calls, emails and letters are logged. Each case's log is stored at:

```
~/.claude/plugins/config/claude-for-legal/legal-clinic/client-comms/[case-id]/log.md
```